# Memo to finance: why a linked app stopped before the bill reached its cap

**Subject:** a reporting app connected to our Claude organization through Linked billing (Claude Platform OAuth, beta)

You asked why the app's requests were refused when our bill for it stood well under the $500 USD that we allowed. The cap and the bill measure different things.

**List prices.** The app's spend cap totals token costs and web search fees at list prices, before any negotiated discount. We have a discount, so the counted amount runs ahead of what we pay, and the cap is reached first.

**A total above $500.** Anthropic serves the request that crosses the cap and lets running requests finish. The counted spend can therefore end past the cap, and further past it when many requests run at the same moment.

**When service resumes.** Refusals last until 00:00 UTC on the first day of next month, unless we raise or remove the cap sooner.

Please keep three settings apart when you budget:

1. *The app's spend cap* is a US dollar amount that limits what this one app can bill us per month. The approval page called it a monthly spend limit, which is why it gets mixed up with the next item.
2. *Our organization's **Monthly spend limit*** covers all of our usage and is set under Spend limits (https://platform.claude.com/spending/spend-limits). An app's cap is allowed to exceed it.
3. *Our default cap* applies in full to every linked app that lacks a cap of its own.

Only the first setting stopped this app.